**Why artifacts in Claude may look slightly different**

You might notice small differences in the experience when Claude makes an artifact such as an HTML app, a mermaid diagram or an SVG. Artifacts are still supported, but the way they are made has changed. When code execution and file creation is turned on in the Claude apps, artifacts are created through Claude's computing environment, the sandbox in which it runs code, and that accounts for the change in appearance.